Equities, options, bonds and crypto are the four asset classes that a Public investor can work with from inside Claude. Across them, the user can check holdings, research assets and preflight trades. The connector that provides these abilities is Public Holdings, which is listed in the Claude marketplace and brings a Public investment portfolio into Claude.